**Q: I live on `ci"` in real vim. I assume Claude Code's vim mode is just basic motions and I'll have to go without?**

You won't have to. Claude Code's vim editor mode has text objects, and they combine with operators such as `d`, `c` and `y` in NORMAL mode. Each comes as an inner form starting with `i` and an around form starting with `a`:

| Object | Inner / around |
| :- | :- |
| Word | `iw` / `aw` |
| Whitespace-delimited WORD | `iW` / `aW` |
| Double quotes | `i"` / `a"` |
| Single quotes | `i'` / `a'` |
| Parentheses | `i(` / `a(` |
| Brackets | `i[` / `a[` |
| Braces | `i{` / `a{` |

That makes `ci"` a change inside double quotes, `da(` a delete around parentheses, and `yiw` a yank of the inner word.